**Setting up versus updating a Slack channel for Claude**

A Slack channel can be set up for Claude with or without setting values in the request, since Set Up Slack Channel accepts them but doesn't demand them. Updates differ: Update Slack Channel and Update Slack Workspace both need the object that holds the values.

```json
{"settings": {"model": "opus"}}
```

In the Claude Tag API (beta, Claude Enterprise only), that object is `settings`, spelled `Settings` in C# and Go.